**Check trust before adding a server to Claude Code**

Before any MCP (Model Context Protocol) server is connected to Claude Code, decide whether you trust it. The check applies to every server individually, and it belongs ahead of the connection, not after it. The concern centers on servers that pull in content from outside, since these can leave you exposed to what is known as prompt injection.